# Decision guide: choosing a Claude Code deny rule for subagents, MCP tools, or `/cd`

Start from what you want to stop in Claude Code, then decide whether the block is total or selective.

**Is it a subagent that Claude launches through the Agent tool?**
- For one subagent, deny `Agent(AgentName)`, filling in a name as in `Agent(Plan)` or `Agent(my-custom-agent)`.
- For built-in and custom subagents together, deny the bare `Agent`.

An `Agent` deny rule can live in either of two places: the `deny` array of your settings, or the `--disallowedTools` flag on the command line. This settings version blocks Explore:

```json
{
  "permissions": {
    "deny": ["Agent(Explore)"]
  }
}
```

**Is it a tool from an MCP server?**
- For the entire server, use `mcp__<server>__*`. With `puppeteer`, `mcp__puppeteer__*` and `mcp__puppeteer` each match all of its tools.
- For one tool, give the full `mcp__<server>__<tool>` name, as in `mcp__puppeteer__puppeteer_navigate`.

**Is it moving the session to another directory with `/cd`?**
- To remove the command, deny the bare `Cd`.
- To rule out particular destinations, deny `Cd(<path-pattern>)`. The check follows every symlink hop, so another path that resolves to the denied one is refused as well.

The last choice differs from the others in who it constrains. `Cd` is not available for Claude to call, which means a `Cd` rule restricts only a person running `/cd`.